A developer building a recipe-suggestion app has set up Claude Platform on AWS, the offering in which Anthropic operates Claude and AWS handles authentication and billing. She is writing her HTTP layer by hand and wonders how a call says where its usage and uploaded files belong.

A workspace answers that question. On Claude Platform on AWS, inference requests (such as generating a recipe) and resource requests both target a workspace, and the caller names it in the `anthropic-workspace-id` header. The value is a tagged ID: the prefix `wrkspc_`, then an alphanumeric identifier. Her header line looks like this:

```text
anthropic-workspace-id: wrkspc_01AbCdEf23GhIj
```

She substitutes her own workspace's ID, keeps the `wrkspc_` prefix, and sends the header on each inference or resource call the recipe app makes.